Surfaces are the product contexts of a Zoom General App, meaning the Zoom products that the app can interact with. The App Types reference in the partner-built Zoom plugin for Claude names eleven of them: Meetings, Webinars, Rooms, Phone, Team Chat, Contact Center, Whiteboard, Virtual Agent, Events, Mail and Workflows. General App is the modular app type on Zoom Marketplace, in which a developer picks what the integration needs.